**Q: I was halfway through paging the Claude cost analytics endpoint, took a long lunch, and now my saved cursor gives me a 410. I assumed cursors were good forever. Can I pick up where I left off?**

You can't resume from that cursor. On the beta Get Cost By Dimension endpoint (`GET /v1/organizations/analytics/cost`), the `next_page` cursor that you pass as the `page` parameter can expire once the underlying data refreshes, and the data is typically refreshed every 4 hours. A request carrying an expired cursor returns HTTP 410. The fix is to start pagination again from the first page: repeat your original query without `page`, then follow the new `next_page` values. A script that exports cost rows should treat 410 as a signal to restart from page one.